The oncall-kit, Anthropic's unmaintained reference implementation for putting Claude in an incident channel, installs no detection routine. Its `oncall-setup` skill states in Phase 4 (Install) that detection stays in the team's deterministic alerting. For the case where a service is launching without alerts, the skill tells Claude to propose starter rules per `templates/routines.md` instead of installing a routine that detects problems.